**`@Image1`, `@Image2`, `@Image3` labels in QuickDesign**

`@Image1`, `@Image2` and `@Image3` are the labels that QuickDesign prompts use for reference images when generating with nano-banana-2 or Seedance 2.0 R2V (reference-to-video). The QuickDesign skill explains that the numbers follow submission order: the first `--reference-image` becomes `@Image1`, the second becomes `@Image2`, the third becomes `@Image3`, and so on. A prompt names the photos by these labels instead of describing what they show.

```bash
--reference-image /path/to/avatar.jpg        # @Image1
--reference-image /path/to/product-side.jpg  # @Image2
--reference-image /path/to/product-top.jpg   # @Image3
```